The head of talent at a manufacturer learns that the company's résumé-screening AI landed in a regulation's high-risk category. With the internal review written, she asks whether she can launch.

The aia-generation skill in the AI Governance plugin of Anthropic's claude-for-legal repository gives Claude three instructions for when a high-risk or equivalent classification applies. Claude flags the classification in the AI impact assessment, citing the specific provision and regime. It notes that the assessment documents the internal review but does not substitute for any formal conformity assessment the regime requires. And it recommends external legal review before deployment in the affected jurisdiction. The finished document is therefore not a launch clearance: like every output of the plugin, it is a draft for attorney review, and a lawyer reviews, verifies and decides.